**Q: When the Claude API skill's search found savings, what produced them? I'd guess clever prompt rewrites.**

It wasn't the prompts. In the first of Anthropic's searches on tau2-bench retail, measured on earlier models, the money came from two moves: turning effort down and dropping one model tier. The prompt edits that the search tried delivered no durable gain. Caching helped as well, and Anthropic measured it separately: the cache breakpoints generated by `/claude-api cost-optimize` reduced cost per task. The pass rate did dip with those breakpoints, but by less than the spread seen between identical runs. These results describe one benchmark on earlier models, so confirm them against your own evaluation.